Quality Score, impression share, keywords and search terms are the platform-specific reports available for Google Ads and Microsoft Ads (Bing) through Windsor.ai for Paid Media, a plugin on the claude.com marketplace. An advertiser who wants to see Meta Ads results split by age, gender, country and placement can use the same plugin, which also supplies creative and lead metrics for Meta Ads.